To fetch a test token as the workload would, match the workload's SPIRE registration entry. On a VM or bare-metal host, that means being the user or process its `unix:` selectors describe. On Kubernetes, it means working inside a pod that meets the selectors and mounts the agent socket, which `kubectl exec` can provide. From either position, `spire-agent api fetch jwt` can return the JWT-SVID whose claims you compare with the Anthropic federation rule before using the Claude API.